A sailing club's booking assistant needs current conditions from the club's own weather function. The developer has been pasting readings into every prompt, whether or not the question needs them.

A custom tool in the Claude Messages API lets Claude request the data. The definition goes in the request's top-level `tools` parameter, shown here for the Python SDK:

```python
tools = [
    {
        "name": "get_weather",
        "description": "Get the current weather in a given location",
        "input_schema": {
            "type": "object",
            "properties": {"location": {"type": "string"}},
            "required": ["location"],
        },
    }
]
```

When Claude calls the tool, its response includes a `tool_use` block with the tool's name and input. The application runs its own function, then returns the output in a `tool_result` block in the following request. The exchange thus spans two requests. Custom tools of this kind work with every Claude model.